One setup is enough to cover every place a team begins a Claude Code session, since sessions from all supported surfaces are routed to a single shared environment. Anthropic describes this behavior for Claude Code self-hosted environments, the option announced in public beta in August 2026 for running sessions on an organization's own compute.